**Q: I figured CI in anthropic-sdk-python catches formatting, so reviewers ignore it in tests and examples. True?**

No. The repository's REVIEW.md states that CI does not check formatting, and its own rules report as Important any code that `./scripts/format` would change, such as missing blank lines between tests.

Docs and examples have a style rule too. A `*Param(...)` constructor in a Markdown doc or in `examples/` is flagged, because request params there are dict literals, like `messages` in the repository's README:

```python
message = client.messages.create(
    max_tokens=1024,
    messages=[
        {
            "role": "user",
            "content": "Hello, Claude",
        }
    ],
    model="claude-opus-5-6",
)
```